What a security control shows once its attestation is gone depends on whether anything else can decide the result. In claude.ai Security posture, whose results the Compliance API exposes, an automatic control still has a check comparing its setting with Anthropic's recommended value, and the result follows that check again. A manual control has only a person's statement to rely on, so with none in effect it is rated `not_attested`, shown as Not attested.